The tally of "steps where the dispatcher saw nothing" looks off in a bike-share rebalancing agent written in Python on `claude-opus-5-6`. Its loop treats a step as non-silent when a text block or a `thinking` block has content, and it uses the tally to decide when to ask Claude for a status line. The request sets the thinking `display` to `"omitted"`.

That setting is the cause. On the Claude API, `"omitted"` returns every `thinking` block empty, so a check on `block.thinking` never passes and the silent-step count comes out wrong. Counting depends on `"updates"`, under which a `thinking` block with text is a progress update, a note on what Claude is doing:

```python
thinking={"type": "adaptive", "display": "updates"},
betas=["thinking-display-updates-2026-08-18"],
```

Both arguments go to `client.beta.messages.create`, since progress updates are in beta.